On one laptop the setup script for a trivia-game studio's Amazon S3 storage uses the admin credential; on a colleague's laptop the same C# script sends a different one. The colleague exported the right token, but an older variable from game-dialogue experiments is still set.

The rule is about precedence. With both `ANTHROPIC_API_KEY` and `ANTHROPIC_AUTH_TOKEN` in the environment, the `ant` CLI and the Anthropic SDKs (Python, TypeScript, C#, and Go among them) send the API key. Admin API requests for customer-owned storage in Enterprise Frontier Safeguards (beta) require an access token with the `org:admin` scope, from an account with the admin role. The fix:

```bash
unset ANTHROPIC_API_KEY
export ANTHROPIC_AUTH_TOKEN="<org:admin access token>"
```

Because the token is short-lived, a later 401 error calls for a new one.